**Labeling rows in a thread list: which one has no parent?**

An admin view that lists the threads of a multiagent Claude Managed Agents (beta) session can label each row by checking whether it has a parent. The row without one is the primary thread, and every row with one is a child thread. The field to read is `parent_thread_id`, where null shows up as `None` in the Python SDK.

```python
for thread in client.beta.sessions.threads.list(session.id):
    role = "primary" if thread.parent_thread_id is None else "child"
    print(thread.id, role)
```